**Q: Our app calls Claude Sonnet 4.6 with adaptive thinking and Claude Haiku 4.5 with a fixed `budget_tokens`. Do I need separate logic for parsing and streaming the reasoning from each?**

The rules are shared. Extended thinking, the deprecated Claude API mode that uses thinking type `"enabled"` and a fixed `budget_tokens`, follows the same rules as adaptive thinking in four areas: the thinking blocks themselves, how they are displayed, how they stream, and how they are billed. What you learned about handling thinking blocks under adaptive thinking on Claude Sonnet 4.6 therefore carries over to extended thinking on Claude Haiku 4.5. The request side is where extended thinking has its own rules, such as budget limits and the beta needed for thinking between tool calls.